Hundreds of turns into a tabletop campaign, a dungeon-master bot lets the group correct an old plot detail far down the history. Cached reads drop, and the developer wants the API to point at the edit. In short test chats it did. Here it says only that nothing is available.

This is the comparison horizon of cache diagnostics, the Claude Messages API feature enabled through `diagnostics.previous_message_id`. In very long conversations where the only change is deep in the message list, `cache_miss_reason` might have the type `unavailable` instead of a precise divergence location. The request itself is processed normally. `unavailable` also appears when `model`, `system` and `tools` match but another prompt-affecting parameter, such as `tool_choice` or `thinking`, differs, so rule that out. Then review the history handling, and keep messages append-only rather than editing earlier entries.